# Briefing for IT and Admins: Controlling Models in Claude Code

**What changed.** Anthropic's changelog announces that admins can now block specific models in Claude Code. The control is a new managed setting named `deniedModels`.

**Who it concerns.** The changelog entry, titled "Admins can block specific models in Claude Code," is filed under the department "IT and admins." It lists three account types: Team, Enterprise and API.

**How the block relates to the list of available models.** Claude Code also has a setting named `availableModels`, which holds the list of models that are allowed. A model named in `deniedModels` is blocked even when `availableModels` allows it. When the two settings disagree about a model, the block is what applies.

**A second control for teams that approve models first.** Some teams approve each model before anyone uses it. For those teams, Anthropic suggests setting `availableModelsMatch` to `exact`. With that value, each entry in `availableModels` allows only the version it names. A newly released model therefore stays blocked until an admin adds it to the list.

**Settings to know:**

- `availableModels` lists the models that are allowed.
- `deniedModels` blocks the specific models it names, including ones that `availableModels` allows.
- `availableModelsMatch`, when set to `exact`, limits every `availableModels` entry to the single version it names.